**Permissions and credential lifetime for a Claude Tag AWS role**

A Claude Tag AWS role should carry a least-privilege permissions policy scoped to the work Claude will do. The check that verifies the connection requires no permissions. Every sign-in hands Claude temporary credentials valid for 1 hour, which is the AWS default. Claude does not ask for another length, and the role's maximum session duration setting has no effect on that hour.